**Q: Our Agent SDK app sets `settingSources` so that it skips the user, project, and local settings files. Does that also let it skip the policy our IT team pushed out?**

No. Managed settings are the settings your organization deploys to developers' machines, and Agent SDK sessions load them even when `settingSources` leaves out the user, project, and local files.

The same reach applies to Claude Code's other surfaces on a developer's machine. The terminal, the VS Code extension, the JetBrains extension, the Code tab in the desktop app, and Agent SDK sessions all read every managed source: server-managed settings, MDM or OS-level policy, the managed settings file, and the Windows HKCU registry value.